**Tool results in the MCP Inspector**

The MCP Inspector, the Python MCP SDK's browser-based tool for testing Model Context Protocol (MCP) servers, shows the result once a tool has run, including any returned content or success messages. The Claude Academy example uses a document reading tool named `read_doc_contents`. Running it with the document ID "deposition.md" displays "Success" together with the text of that document.